Xvfb, Mutter and Tint2 supply the visible side of the computing environment for Claude's computer use tool. Xvfb provides the virtual display, an X11 display server that renders the desktop Claude receives as screenshots and controls with mouse and keyboard actions. Mutter is the window manager and Tint2 is the panel of a lightweight desktop UI running on Linux. Preinstalled applications include Firefox, LibreOffice, text editors and file managers, which Claude can use to complete tasks.